**Which `SameSite` value for a Claude sign-in cookie?**

*House style is `Strict` on every cookie we set. I'm adding one for Sign in with Claude.*

Make this one `SameSite=Lax`. Sign in with Claude (beta) has your back end store `state`, `nonce`, and the PKCE code verifier with the browser session, and a cookie ties those values to the browser. That cookie must arrive with the redirect from `auth.claude.com` back to your app, which is why it needs `Lax`.

The requirement applies only to the cookie doing that job. It can be a dedicated one, separate from the cookie for your main session. With that split, the main session cookie keeps its `Strict` setting unchanged.